**Glossary: terms for project sessions in the Compliance API**

These terms apply to `GET /v1/compliance/apps/sessions/remote`, the remote session list. It is available only to Claude Enterprise organizations (coverage of some products is in beta) and needs a Compliance Access Key with `read:compliance_user_data`.

**`claude_projects`.** The `product_surface` value on the sessions that run a project's conversation and threads in the new projects experience. The conversation and each thread run as one or more remote sessions. On each, `claude_project_id` holds the project's ID, `user` is the project's owner, and `agent_id` is `null`.

**`is_coordinated`.** A List projects field that is `true` for projects in the new projects experience. Only those IDs are valid in `project_ids[]`.

**`project_ids[]`.** The filter that limits the list to the sessions of 1–10 projects. Expect a 400 if the projects hold more than 5,000 sessions between them, if `user_ids[]` is also present, or if the request doesn't cover exactly one organization.

**Thread on a user's machine.** A thread that can be returned as a local session too. No field ties the local record to the remote one.

**Moved-in session.** A session brought over from a classic project. The filter returns most of these, and they retain their own `product_surface`, such as `cowork_remote`.

**Scheduled task run.** A run either takes place in the project's conversation or a thread, which the filter returns, or has a session of its own. The filter can return the second kind if the run started on or after November 24, 2026. Such a session keeps its own `product_surface`, which is `null` for a Claude Code scheduled task.

**Session started for a user.** A session that one of the project's sessions starts on a user's behalf. Threads on a user's machine aside, the filter doesn't return these, and the project's `chats_count` excludes them.